One company's success story is useful to an independent IT consultant, but her clients include a retailer, an insurer and a manufacturer. She wants lessons that come from many deployments, and she learns best when practitioners answer questions.

The on-demand claude.com webinar "How Anthropic and Asana transform work at scale with AI agents" includes both. After Tony Chang, AI Studio Product Lead at Asana, shares his company's experience, Janak Sevak of Applied AI at Anthropic presents patterns from numerous customer implementations. Sevak's material draws on many customers, which matches the consultant's mixed client list. The session then concludes with a Q&A with both speakers, Chang and Sevak, on implementing AI agents at scale. To get the cross-customer view, she should watch Sevak's talk and stay for that closing Q&A.